An interactive-fiction game keeps its sessions from growing too long with a simple rule in the client code: on each turn, drop the oldest message before calling the Claude API. Prompt caching is enabled, but late in a session every turn is slow to start.

Trimming on the client every turn edits history already sent, so it restarts the prompt cache every turn. When history has to shrink, two server-side features behave better. Context editing clears older content on the server, and server-side compaction summarizes it. Each restarts the cache only when it actually clears or summarizes, so the turns in between can keep reading from the cache.

The developer should remove the per-turn trimming and use one of these instead. With context editing, each clear should remove enough at once to make the restart worth it. An eval should check that the game still recalls earlier plot details.